Three operations on Zoom Contact Center variable logs appear in the granular scopes reference of the Zoom plugin for Claude (anthropics/knowledge-work-plugins), and each needs a different OAuth permission. An app that lists the logs needs `contact_center:read:list_variable_logs:admin`. One that removes a log needs `contact_center:delete:variable_log:admin`, and one that retrieves a single log needs `contact_center:read:variable_log:admin`.